When a conversation in Claude Desktop on 3P displays an error where a connector's interactive widget should be, `disableNonessentialServices` may be set to `true`. That value blocks `*.claudemcpcontent.com`, the domain on which each widget loads inside a sandboxed iframe. These widgets are called MCP Apps, and they replace the plain-text result of a tool for the connectors that return them. For MCP Apps to appear, leave the key unset or set it to `false`, and let the widget hosts through the perimeter firewall.